**Q: Beyond getting entity names right, what else does the /signature-request skill recommend around signing?**

Two further tips appear in the skill, which is part of Anthropic's Legal Productivity Plugin in the anthropics/knowledge-work-plugins repository.

The first is to verify authority: make sure that each signer is authorized to bind their organization. This matches the pre-signature checklist item requiring signature blocks to match the authorized signers.

The second is to keep a copy. Executed copies, meaning the signed versions, should be filed immediately after execution in cloud storage or the CLM (contract lifecycle management system). The skill denotes those two destinations with the placeholders `~~cloud storage` and `~~CLM`.